# Design note: managing Claude API keys across environments

**Context.** Our application calls the Claude API from development, testing and production, and the number of secrets that we hold keeps growing. This note records four decisions.

**One key per environment.** Development, testing and production each get a different Claude API key. We can then match usage to each internal use case. Should one key be compromised, we can disable just that use case quickly and limit the damage.

**Injection through environment variables.** The application receives its key from an environment variable. In the cloud deployment, the provider's secret management solution supplies that variable; this approach applies on hosts such as AWS, GCP, Azure, Vercel and Heroku. Dotenv files, which are local `.env` files that hold secrets, give way to encrypted secret storage in the cloud.

**Scheduled rotation.** Rotation means creating new keys and deactivating the old ones. We will do it on a consistent schedule of every 90 days, the example interval that Anthropic gives. The routine reduces the risk if a key is ever compromised.

**A Key Management System.** A Key Management System (KMS) is a central solution for storing, accessing and managing secret keys, API keys included. It suits an organization whose secrets multiply as it scales. A KMS provides:

- a single secure, encrypted location for all secrets
- fine-grained controls over who can view or use a specific key
- audit trails that record access and changes
- easy, regular key rotation
- integration with popular cloud platforms and development tools, which many KMS solutions offer